Ten minutes is how long the Anthropic TypeScript SDK lets a Claude API request run, by default, before it times out. A different limit is expressed in milliseconds and counts per attempt, so `120 * 1000` allows two minutes for each try. The limit can be client-wide, as in `new Anthropic({ timeout: 60 * 1000 })`, or specific to one request. In both places the option is called `timeout`.

```typescript
await client.messages.create(
  {
    max_tokens: 1024,
    messages: [{ role: "user", content: "Hello, Claude" }],
    model: "claude-opus-5-6"
  },
  { timeout: 120 * 1000 }
);
```